**Briefing: tokens and identity when joining through the Zoom Meeting SDK for Web**

*Based on the error-code reference in the Zoom plugin, a Claude plugin for Zoom integrations in Anthropic's knowledge-work-plugins repository.*

**The rule dated March 2, 2026.** The reference states that, starting March 2, 2026, anonymous joins to external meetings are blocked and the app must provide a valid OBF or ZAK token. An OBF token is generated via the Zoom API, a user's ZAK token comes from `/users/me/zak`, and the token goes in the `obfToken` or `zak` join parameter. An anonymous attempt that is not allowed returns `4012` NOT_ALLOW_ANONYMOUS_JOIN. A token that is invalid or missing returns `4013` USER_LEVEL_TOKEN_NOT_HAVE_HOST_ZAK_OBF, and the check is whether it is expired or malformed.

**Cross-account joins.** A separate code, `4011` NOT_ALLOW_CROSS_JOIN, reports that a cross-account join was blocked. Its listed fix is to publish the app on Marketplace (see 6.1 ToS).

**Token validation and permissions.** When token validation fails, the SDK returns `3265` TOKEN_ERROR or the alternate `3623` TOKEN_ERROR_ALT, and the ZAK/OBF token's format and expiry need checking. Insufficient permissions produce `3713` NO_PERMISSION, which is resolved by verifying account permissions and scopes.

**Meetings and webinars that ask who is joining.** Four codes cover registration and login. A webinar that needs an email returns `3000` EMAIL_REQUIRED until `userEmail` is in the join params. A meeting that requires registration returns `3099` REGISTRATION_REQUIRED, and the app must get the `tk` token from the registration API. `3100` LOGIN_REQUIRED means a Zoom login is required, so a ZAK token is provided for an authenticated join. `3624` HOST_EMAIL_REQUIRED means the webinar needs its host or alternative host, and host credentials are used to start it.